A solo founder selling property-management software learns that one large customer's developers want to write their own tools that pull from his product and react to its events. He asks whether supporting them is worth his time. Anthropic's "The Founder's Playbook: Building an AI-Native Startup" gives this a high rank: letting customers build on top of a product, rather than just use it, is what the guide calls "the deepest form of lock-in." Lock-in here means that a product is so embedded in a customer's operations that switching becomes a full-scale operational project. The guide also says how to get there. Claude Code can build the APIs, webhooks and SDKs that allow customers to build on the product, in addition to the native integrations it helps create with the systems target users depend on.